Slack guests may come to see Claude Tag's instructions once it is allowed to work in their channel, so the amount to regard as exposed is worth knowing first. The smaller exposure covers the instructions written for the channel itself and those in bundles attached directly to it; that is the `Channel only` option. The larger one adds everything that the scope (Slack-wide, workspace or channel) inherits, and it comes with `Full access`. Both are values of the Claude Tag setting `How should Claude work in channels with guests`.